Before reporting on a founder's Claude Managed Agent, Claude has to learn the current state of the build. It gets that from six items inside `./my-agent/`: the files `build-sheet.json`, `IDS.env`, `NEXT-DIRECTIONS.md` and `outcome.md`, the `evals/` directory, and the existing `agent-overview.html` page. Reading them is the first instruction in the `wrap-up` skill, which ships with the anthropics/launch-your-agent repository on GitHub for closing out or revisiting a build.